**Q: When a usage-limit warning shows up, can I tell if the account has extra usage on? Separately, a message with a giant `pasted_content` lost its pastes.**

Version 0.3.295 of the TypeScript Claude Agent SDK explains both.

It added `overageEnabled` to `SDKRateLimitInfo`. On usage-limit warnings, that field tells you whether the account has extra usage turned on, so your app can word the warning accordingly.

The same release changed `pasted_content` on user messages to be ignored when it holds over 1,000 entries and blocks in all. Entries and blocks are counted together, so keep their combined number at 1,000 or below.